**Q: My colleague told me a tax ID is mandatory for Claude Max, but I opened the signup form and there's no box for one anywhere. Is the page broken?**

Your colleague is mistaken, and a missing box doesn't have to mean a broken page. In the signup for a paid Claude subscription (Pro, Max, or Ultra), the Tax or VAT ID field is optional. It is also conditional: it appears after you enter your address information, and only if that address is eligible for tax purposes. Fill in your address first and then look again. If the address qualifies, the field appears and you can choose whether to use it. If the address isn't eligible, you won't be shown the field.